**Error messages that let Claude recover**

A failed lookup in an MCP tool need not end the task if the message suggests what to try next. "Item ${id} not found. Use search_items to find valid IDs." does this by naming another tool. Such a message should travel as an MCP tool error, since an exception can crash the transport:

```typescript
return {
  isError: true,
  content: [{
    type: "text",
    text: `Item ${id} not found. Use search_items to find valid IDs.`,
  }],
};
```

The pattern, meant to give enough detail for recovery or a different retry, is from the `build-mcp-server` skill's tool-design reference in the `mcp-server-dev` plugin.